# Troubleshooting Claude Code: blank transcript areas, stuck writes, stopped commands

## Blank regions appear when scrolling in fullscreen mode

Fullscreen rendering uses virtual scrolling. If you scroll and find empty space where messages belong, set `CLAUDE_CODE_DISABLE_VIRTUAL_SCROLL` to `1`. Claude Code then renders every message in the transcript.

## A long file write looks frozen

Check whether tool inputs are streaming. Fine-grained tool streaming delivers a tool's input while Claude generates it, and without it a long write can appear stuck. The default depends on where requests go:

| Connection | Default |
|---|---|
| Anthropic API, Claude Code v2.1.361 or later | On |
| Amazon Bedrock or Google Cloud's Agent Platform | On for some models |
| An `ANTHROPIC_*BASE_URL` variable pointing at a gateway or proxy | Off |

Look first for `CLAUDE_CODE_ENABLE_FINE_GRAINED_TOOL_STREAMING=0` in your shell or settings, since `0` opts out. Behind a gateway or proxy, set the variable to `1`. That turns streaming on for new conversations, so start a fresh one to see the change.

```bash
export CLAUDE_CODE_ENABLE_FINE_GRAINED_TOOL_STREAMING="1"
claude
```

## A background PowerShell command stops on Windows

Claude Code normally starts PowerShell tool commands through a `cmd.exe` launcher. The launcher lets a command running in the background carry over to the session's next process, for example when you background the session. `CLAUDE_CODE_DISABLE_WINDOWS_SHELL_LAUNCHER=1`, available from v2.1.269, starts those commands directly, and a backgrounded PowerShell command then ends when the session's process exits. Print the value to see whether it is set:

```powershell
echo $env:CLAUDE_CODE_DISABLE_WINDOWS_SHELL_LAUNCHER
```

Remove the variable and relaunch `claude` to get the launcher back. The variable has no influence on Bash commands.